Riverside is a plugin listed in the Claude marketplace at claude.com/marketplace/plugins/riverside. Its listing carries the label "Anthropic verified" and describes the plugin's subject as the "Riverside podcast and recording platform." The plugin shares its name with that platform, and the work it covers concerns the recordings, transcripts, content and clips that belong to it.